**I'm new to healthcare, so maybe this is obvious. Am I right that Curative's CEO sees faster insurer contracting as good for small practices, too?**

Yes. Fred Turner, CEO of the health insurer Curative, believes faster contracting helps small medical practices stay independent. His reasoning concerns the income a new practice misses while it waits. In Anthropic's November 10, 2026 article about Curative's agents on Claude, he said: "If you start a medical practice and it takes three months to get in network and credentialed, you're just not getting paid for three months." At Curative, a credentialing agent checks a provider's licenses once the contract is signed.